**Q: We're building a tool that manages Zoom Team Chat shared spaces from start to finish, including handing a space over to a new owner. Which scopes cover the space itself?**

According to the granular OAuth scopes reference in the Zoom plugin from Anthropic's knowledge-work-plugins repository, six scopes cover these shared space operations:

- Create: `team_chat:write:shared_space`
- Get: `team_chat:read:shared_space`
- Update settings: `team_chat:update:shared_space`
- Delete: `team_chat:delete:shared_space`
- List: `team_chat:read:list_shared_spaces`
- Transfer ownership: `team_chat:update:shared_space_owner`

Each is also listed with an `:admin` suffix, such as `team_chat:update:shared_space_owner:admin`. The handover you describe is the "Transfer shared space ownership" endpoint, and it has its own scope, separate from the one for updating a space's settings.